**How do I stop Claude Code from picking my task back up after the limit resets?**

*I hit my claude.ai usage limit and the bottom of the session says it will continue automatically. I don't want that this time.*

Claude Code is in its usage-limit wait: it holds the open session and resumes the task once your claude.ai limit resets. There are three ways to cancel it. Press `Esc` while the prompt is empty, press `Ctrl+C`, or run `/rate-limit-options` and choose **Don't continue automatically**. The `Esc` route is for an empty prompt, so clear anything you've typed first. Whichever method you use, Claude Code prints a confirmation line beginning with `Automatic continue cancelled`, so you can check that the wait really ended.